The `aud` claim in a decoded Google identity token reflects the `audience` that the workload asked for. In Workload Identity Federation (WIF) from Google Cloud to the Claude API, that value should be the one registered on the Anthropic side, such as `https://api.anthropic.com`. A metadata server request containing `audience=https://api.anthropic.com` yields a payload with this field:

```json
"aud": "https://api.anthropic.com"
```

The gcloud CLI takes the same value through `--audiences`.